A school's IT coordinator, Marcus, wrote a small bot to announce schedule changes to staff in Zoom chat. The announcements are not going out, and he is unsure where to look first.

The team-chat troubleshooting guide in the partner-built Zoom plugin, part of Anthropic's knowledge-work-plugins GitHub repository, gives one check for messages that are not sending: confirm that the correct API is being used. Zoom's two chat APIs expect different credentials.

- The Team Chat API uses a user OAuth token.
- The Chatbot API uses a bot token together with a `robot_jid`.

Marcus should therefore identify which of the two APIs his code calls and compare that with the credentials it supplies. If it calls the Chatbot API, it needs both the bot token and the `robot_jid`. If it calls the Team Chat API, it needs a user OAuth token.